"Ask" is one of the two ways that the proposal-builder skill in Anthropic's Small Business plugin lets Claude resolve a discovery gap, which is a missing piece of information about a customer's job that would change the price. The skill tells Claude to ask when two conditions hold: the answer materially changes the price, and the business owner can get that answer quickly. The other permitted resolution is to assume in writing.